Before every onboarding session, Adaeze, who trains new platform engineers at a logistics firm, messages an administrator to ask, "Is the Compliance API on for us?" She copies the reply into a spreadsheet that is often out of date.

One request to the Claude API answers the question. The beta Get Compliance Settings endpoint, `GET /v1/organizations/compliance_settings`, returns a `state` field that says whether the Compliance API is enabled for the organization. The field is an object, and the answer is in its `type`:

```json
"state": {
  "type": "enabled"
}
```

A `type` of `"enabled"` means the Compliance API is on, and `"disabled"` means it is off. One condition affects the reading: an organization with a parent organization sees the state inherited from the parent's configuration, or `enabled` if the Compliance API is on for that organization by itself.